**So now that my agent has Claude's memory tool, I'm tempted to have it save full transcripts and whatever else comes up, just in case. Good idea?**

No. Files kept by the memory tool (`memory_20250818`, a Claude API tool whose storage your application controls) should hold task-relevant patterns rather than conversation history. Give them a clear directory structure and descriptive names, such as `/memories/concurrency_patterns/thread_safety.md`, and review and clean them up periodically.

There are three things to avoid. Do not store sensitive information such as passwords, API keys or PII (personally identifiable information). Do not let memory grow unbounded, and do not store everything indiscriminately. This guidance comes from the Claude Cookbook tutorial for Claude Sonnet 4.6, dated May 22, 2025, which described memory as beta.